**Does Haiku get region control too, or is that reserved for Opus? We're looking at Claude Haiku 5.5.**

Claude Haiku 5.5 supports data residency, so you can choose where its inference runs with `inference_geo` (`"us"` or `"global"`). Through the Messages API it works on the Claude API, Claude Platform on AWS, and Claude Models on Google Cloud (Anthropic managed). Through Claude Managed Agents it works on the Claude API and Claude Platform on AWS; the Anthropic-managed Google Cloud platform lists only the Messages API for this feature.

Budget for the price difference: `inference_geo: "us"` costs 1.1x the standard rate, and on Claude Haiku 5.5 that multiplier also applies to the higher prices for prompts over 100,000 tokens.